# Design note: what limits Claude's reach into Atlassian Cloud

Several separate mechanisms determine how far Claude Tag can reach once Jira and Confluence are connected.

**Which content is readable.** The Atlassian account sets this limit, because the **Jira & Confluence** connector reads anything its account can read. An account made only for Claude, such as `claude@yourcompany.example.com`, and added to selected Jira projects and Confluence spaces, holds Claude's access to precisely those grants.

**Where the token goes.** The connect form, with **Use an API token** selected, takes three values before the admin clicks **Connect**: the dedicated account's email address, the Atlassian API token, and the organization's own site hostname, for example `your-domain.atlassian.net`. Claude sends the token to that site and no other.

**Where the token is applied.** The credential is added at the network boundary by the Agent Proxy, which does so outside the sandbox.

**Which channels can use it.** The two Atlassian Cloud setups start from opposite defaults:

- On the **Claude's connectors** tab, the first credential added for a service goes live in every workspace and channel upon saving. An admin who wants it in fewer places needs to look into where a new connector applies before clicking **Connect**.
- Organizations that require tokens with scopes connect through Atlassian's gateway, `api.atlassian.com`, in place of the **Jira & Confluence** entry, and they put that connector in a new bundle. A new bundle has no places, meaning workspaces or channels where it applies, so the token is unavailable to every channel until the admin adds some.